How large is the working context once Claude's threshold compaction has summarized the earlier conversation? The Messages API response answers this when the `compact-2026-01-12` beta is in use. Usage is listed one sampling step at a time, and the token counts of the last step show the effective post-compaction size. That figure is read from the last element of the `usage.iterations` array.